A redirect URL appears in two places when an app authorizes against the Zoom Team Chat API: in the Zoom Marketplace config, and in the request that exchanges the authorization `code` for tokens. When those two values do not match, the error is `Invalid redirect`. That explanation is given under common errors in the Zoom plugin's Team Chat OAuth setup example, published in the anthropics/knowledge-work-plugins GitHub repository.